**If Claude's tool arguments get mangled during streaming, the Java SDK gives me the partial JSON string so I can repair it, correct?**

Not in the message you get from `MessageAccumulator`, the Anthropic Java SDK helper that builds the final `Message` from stream events. There, a tool call's input comes back as the empty object `{}` in two situations: the input was cut off, or it wasn't valid JSON.

An input of `{}` can therefore stand for a damaged call. If your own code executes the tools, do two checks before running one: look at `stopReason()`, which says why the response ended, and look at the input itself to confirm that it holds the values your tool needs.